**Writing an official MCP extension**

An author drafting an official addition to the Model Context Protocol (MCP) is required (MUST) to write in the core specification's language, which follows BCP 14, RFC 2119 and RFC 8174. The wording SHOULD also read as though it belonged to the core specification. The result is a versioned document stored in an `ext-` repository, like the `oauth-client-credentials` specification in `ext-auth`. SEP-2133, created 2025-01-21 and not updated after finalization, called that document the extension.